Members' use of Claude in Xcode depends on an organization setting, and the Claude Compliance API keeps a record of changes to it. To find one, call `GET /v1/compliance/activities`, open a `ClaudeOrganizationSettingsUpdated` activity, and look through its `updates`. The relevant entry reports old and new states in `previous_value` and `current_value`, which are boolean or null and may be absent. It matches the `ClaudeInXcodeEnabled` schema object and is identified by the `type` `claude_in_xcode_enabled`.